**We keep a few skills checked into our repository. Will Claude see them when I ask it for something from Slack?**

It will, provided they are in the repository's `.claude/skills/` folder. When Claude Tag clones a repository into a session, the skills in that folder load along with the repository's instruction files, such as `CLAUDE.md`. Claude can then use them in sessions that have the repository.

That condition matters: these skills come with the clone. A Claude Tag session starts without any repository checked out and clones one when your request names it, so mention the repository in the first message of the thread if you want its skills available.